**Are two retries enough for an agent with background jobs?**

*The Python SDK already retries failed requests, so I planned to keep the default for my async tool loop on the Claude Messages API.*

Anthropic's example Python async tool loop doesn't keep it. The SDK's default is 2 retries, and the example configures its client to retry a failed request up to 10 times. The reason is the running work: a short API overload could otherwise end the loop while an async call is still going.

Those 10 retries usually take under a minute, or longer if the API says how long to wait. If the last one also fails, or the SDK doesn't retry that error, the loop ends and its cleanup stops the running work.